# Worked Example: Following an Expectation Through skill-creator

In Anthropic's skill-creator plugin (repository anthropics/claude-plugins-official), an expectation is a verifiable statement about a task's result. Expectations are written in `evals.json`, where each entry of the `evals` array also has a unique integer `id`, a `prompt` (the task to execute), an `expected_output` (a human-readable description of success) and optionally `files` (input paths relative to the skill root). Typical wordings are "The output includes X" and "The skill used script Y".

Graded expectations appear in `grading.json`, the grader agent's output. The schema's sample includes this item:

```json
{
  "text": "The output includes the name 'John Smith'",
  "passed": true,
  "evidence": "Found in transcript Step 3: 'Extracted names: John Smith, Sarah Johnson'"
}
```

The statement is kept in `text`, the boolean verdict in `passed` and the support in `evidence`. Verdicts are aggregated in `summary` as `passed`, `failed`, `total` and `pass_rate`.

Passing did not make this a strong assertion. The sample's `eval_feedback` points out that a hallucinated document mentioning the name would pass too, because the assertion checks presence but not correctness.

Other parts of the file add context to a verdict. `claims` lists claims extracted from the output and verified:

```json
{
  "claim": "The form has 12 fillable fields",
  "type": "factual",
  "verified": true,
  "evidence": "Counted 12 fields in field_info.json"
}
```

`user_notes_summary` collects issues that the executor flagged. In the sample, `uncertainties` holds "Used 2023 data, may be stale", `needs_review` is empty and `workarounds` holds "Fell back to text overlay for non-fillable fields".